A build engineer checks Claude Code's arithmetic by multiplying token counts by list prices. His result is $2.00, but `/usage` shows $2.20, and a run that he limited with `--max-budget-usd` used up its budget faster than his own sums predicted.

The difference fits the data residency rate. When a response from the Claude API is billed at the 1.1× data residency rate, Claude Code multiplies the list price of that response's tokens by 1.1 in the session cost figure. If all of his responses were billed that way, $2.00 × 1.1 gives $2.20.

The multiplied amount appears in three places: the session cost in `/usage`, the status line's cost field, which shows the same total, and the spend counted toward `--max-budget-usd`. He should allow for the factor when choosing that flag's value. The multiplier applies per response, only to those billed at that rate.